# Troubleshooting: an archive request on Google Cloud

**Situation.** You use Claude Managed Agents (beta) on Google Cloud (Anthropic managed), and your command for archiving a deployment, a configured instance of an agent, does not succeed. Compare it with this form:

```bash
curl https://claude.googleapis.com/v1/projects/$ANTHROPIC_GOOGLE_CLOUD_PROJECT/locations/global/workspaces/$ANTHROPIC_GOOGLE_CLOUD_WORKSPACE_ID/invoke/v1/deployments/$DEPLOYMENT_ID/archive \
    -X POST \
    -H 'Content-Length: 0' \
    -H 'anthropic-version: 2026-10-21' \
    -H 'anthropic-beta: managed-agents-2026-04-01' \
    -H "Authorization: Bearer $(gcloud auth application-default print-access-token)"
```

**Check the front of the URL.** The host is `claude.googleapis.com`. The Google Cloud project follows `projects/`, the location segment is `locations/global`, and the workspace ID follows `workspaces/`. Both the project and the workspace ID belong in the path, so confirm that their shell variables are set.

**Check the end of the URL.** After `/invoke` comes the ordinary Claude API route, `/v1/deployments/{deployment_id}/archive`. The `deployment_id` segment is a string containing the unique identifier of the deployment you want archived. The method is POST, sent without a body and with `Content-Length: 0`.

**Check the token.** The bearer value is the output of `gcloud auth application-default print-access-token`. A command copied from a direct Claude API script would still carry `$ANTHROPIC_API_KEY` in that position.

**Check the version and beta values.** Archive Deployment is part of the beta API. The command above uses `managed-agents-2026-04-01` for `anthropic-beta` and `2026-10-21` for `anthropic-version`. The two values contain different dates, so make sure that they were not swapped or merged.